When a drone survey company stops an agent, it wants the flight log tools to shut that agent out without a wait. Its agents run on a self-hosted Claude Managed Agents deployment, with Keycloak accepting their workload authorization grants. After an agent's Keycloak user is disabled, an issued token can work for 5 more minutes, unless the MCP server introspects the token each time. The company chooses introspection, meaning that the server asks Keycloak about the token.

That choice adds two pieces to the realm. The first is a second client, with **Client authentication** on and **Standard Token Exchange** off. The second is an extra mapper in each client scope: alongside the **Audience** mapper that holds the MCP server's URL in **Included Custom Audience**, a second **Audience** mapper names the introspection client in **Included Client Audience**. A realm whose MCP server doesn't introspect tokens needs neither piece.